Everything on Rashid's workstation is compiled with the Go toolchain, including the helpers for his warehouse-labeling service. He wants the command-line tool for signing in to the Claude API handled the same way, but his Go installation is a couple of years old.

The `ant` CLI can be installed from source with `go install`, which requires Go 1.26.11 or later, so Rashid upgrades Go first. Then he runs:

```bash
go install github.com/anthropics/anthropic-cli/v2/cmd/ant@latest
```

`go install` places the binary in `$(go env GOPATH)/bin`. That directory must be on his `PATH`, and if it isn't already, he adds it:

```bash
export PATH="$PATH:$(go env GOPATH)/bin"
```

With the binary reachable, `ant auth login` opens his browser and signs him in, storing an access token for the workspace he selects.